# How to start a Model Context Protocol server project in Ruby

The Model Context Protocol (MCP) lets a server offer tools, resources and prompts to a host application such as Claude for Desktop. These steps prepare the Ruby project for the weather server in the "Build an MCP server" tutorial (version 2026-07-28), which assumes familiarity with Ruby and with LLMs like Claude.

**1. Check the versions.** The tutorial needs Ruby 3.4 or higher and version 1.6.0 or higher of the Ruby MCP SDK. Print the installed Ruby version first:

```bash
ruby --version
```

**2. Create the project.** On macOS or Linux, run:

```bash
mkdir weather
cd weather
bundle init
bundle add mcp
touch weather.rb
```

Here `bundle init` creates the Gemfile, and `bundle add mcp` adds the MCP SDK as a dependency. Windows PowerShell uses the same first four commands, and only the last one changes:

```powershell
new-item weather.rb
```

**3. Load the libraries.** Put these lines at the top of `weather.rb`:

```ruby
require "json"
require "mcp"
require "net/http"
require "uri"

NWS_API_BASE = "https://api.weather.gov"
USER_AGENT = "weather-app/1.0"
```

The line `require "mcp"` loads the gem added in step 2. That gem, named `mcp`, is the Model Context Protocol SDK for Ruby, and it supplies classes for implementing a server and for the stdio transport, which carries messages over standard input and output. The two constants hold the base URL of the National Weather Service (NWS) API and the user agent string that the server sends with its requests.